A balanced model suits everyday work that needs quick responses and intelligence together. Anthropic's latest release in that category on February 17, 2026 performed better at agentic search and consumed fewer tokens doing so. It supported extended thinking from launch, and its 1M token context window was then in beta. That model on Claude Platform was Claude Sonnet 4.6.